**Claude Tag as first responder for CI/CD failures at Anthropic**

Sachin Malhotra, an engineer on Anthropic's Continuous Integration (CI) team, built the agent that powers CI incident response at the company. He described it in the Anthropic article "Claude on call: How Claude Tag serves as Anthropic's first responder for CI/CD failures," dated August 18, 2026. Claude Tag is the product through which Claude is added to a Slack channel, where engineers bring it in by writing @Claude.

When the article appeared, Claude Tag had held the first-responder role for CI/CD failures for several months. Malhotra reported that every recent incident with a situation report had its first one authored by Claude, and that the first analysis was typically published within 15 minutes.

Malhotra's design begins with four requirements for any on-call agent. Memory lets the agent remember what has already been done. Connections and access let it investigate, understand and act. Schedules tell it when to get back to work, and instructions tell it what to do.

According to the CI team, assembling its setup took hours, not days. The team also created a generalized on-call setup kit in GitHub for others who want a similar agent. The kit transforms a team's own incident history into triage playbooks. What the team ends up with is a read-only Claude in its incident channel that diagnoses, escalates and learns. Anyone evaluating the kit can watch it run against a fictional team's history in about ten minutes.